**Q: Some labels on our floor plan are tiny or printed sideways. I assume the Claude for Manufacturing setup makes a best guess at the asset and lets me fix it afterwards?**

It does not guess. The `daily-production-report` skill gives every label on the floor plan a read mark, either `clear` or `unsure`. A label is `unsure` when it is small, rotated, overlapped, cut off or low-contrast, so your tiny and sideways labels fall in that group. The skill's instruction to Claude is firm: "Never propose an asset from an `unsure` label." Instead, Claude quotes what it read, adds a question mark, and asks you to correct it.